The replacement `text` block is how the MCP connector (beta, `mcp-client-2026-11-21`) signals that the Claude Messages API left out an image from a Model Context Protocol (MCP) tool. Claude and the developer both receive it where the image would have been, and the response continues. It says that an image was left out, but the wording can change, so code tests `type`, as in this Python SDK snippet:

```python
for block in response.content:
    if block.type == "mcp_tool_result":
        for item in block.content:
            print(item.type)  # "image" or "text"
```